Entering the Claude Console by signing in from the AWS Console scopes the session to your Claude Platform on AWS organization, which is separate from any other organization your company has with Anthropic. To confirm that you came in this way, look at the bottom-left corner of the sidebar. The label shown there reads **Account managed by AWS**.